# Checklist: Proposing to Bring Skill Archives Back to MCP

SEP-2640, the Skills Extension for the Model Context Protocol (MCP), created 2026-04-23 and now Final, serves an Agent Skill's files as individual resources. Archive distribution, meaning a skill directory packed into one tar or ZIP file, sits in its "Deferred Features" appendix. Items there were dropped from earlier revisions before review concluded and are outside the extension. The objections were written down so that a new proposal starts from them and does not have to rediscover them.

**Can you bound the risk of unpacking on the host?** The recorded objection is that extraction opens an attack surface out of proportion to the gain. A host would have to handle setuid and setgid bits, device nodes and other non-regular entries, decompression bombs, path traversal, links that escape the skill directory, and names that collide under case or Unicode normalization and silently overwrite `SKILL.md`. One missed item makes the host exploitable by every server it connects to, while individually addressable resources carry no comparable risk. The SEP suggests, as a possibility only, a restricted profile with no symlinks, no non-regular entries and a declared uncompressed size.

**Is the archive strictly an optimization?** It must never be the sole way to retrieve a skill, so that the compatibility floor stays flat.

**Does it match the skill's entry?** An entry's `resources` field enumerates the skill's files. Any archive form would be required to unpack to exactly that set.

The SEP names the first two questions as the ones to settle first.